# Worked Example: Picking Up an Eviction Case from a Handoff Memo

Suppose a student joining a law school clinic inherits an eviction case, along with a memo produced by `/semester-handoff`, the offboarding skill in Anthropic's legal-clinic plugin (anthropics/claude-for-legal). The skill argues that a case file and intake summary alone are never enough. It says two weeks get wasted re-learning the case while the client's calls go unanswered and old questions are repeated. The memo is meant to prevent that.

**Deadlines come first.** The student starts at the table drawn from `deadlines.yaml`, which lists due date, type, description and notes. A tight date carries the label "URGENT — due within [N] days of semester start". Her first job is to confirm that each deadline is accurate and owned.

**Then the professor's flags.** This section was added through professor review before the memo reached her. One of the template's sample flags reads: "client has requested all mail go to PO box not home address".

**Next, the pointers.** The documents section gives each item's date, type, path and status (filed, drafted or in review queue) but not its content, so she opens the files themselves. The communications summary is only three lines, so she reads the full `client-comms/[case-id]/log.md`.

**Finally, the first-week priorities.** The list has three kinds of item, shown with the template's examples:

1. A specific action: "Call [client] within 48 hours of taking the case. Introduce yourself. Confirm you've received the case file."
2. A deadline-driven task: "Answer to eviction complaint is due [date]. Review outgoing student's draft, revise, file."
3. A knowledge gap: "Read outgoing student's memo on the habitability defense before the 4/28 status conference."